**Four wrong assumptions about Message Batches in the Anthropic C# SDK**

Developers new to batching Claude requests, meaning submitting several at once and collecting the answers later, tend to guess at the C# API. Four guesses that miss are corrected below. Throughout, `client` is an `AnthropicClient` and `batch` is the object returned by `client.Messages.Batches.Create`.

**"The model is chosen once for the whole batch."** Every entry in `BatchCreateParams.Requests` carries a `Params` object, and `Model`, `MaxTokens` and `Messages` are set there, request by request. `CustomID`, your label for the request, is a sibling of `Params` and does not go inside it.

```csharp
new()
{
    CustomID = "caption-7",
    Params = new()
    {
        Model = "claude-opus-5-6",
        MaxTokens = 1024,
        Messages = [new UserMessageParam { Content = "Write a caption for a lighthouse at dusk." }],
    },
}
```

**"The results method must be called `Results`."** The C# SDK has no `client.Messages.Batches.Results(...)`. Call `ResultsStreaming` with the batch's `ID`, and expect its items in no fixed order.

**"All three batch calls take a plain `await`."** Two of them do: `Create` and `Retrieve`. The third hands over one item after another, so it sits in an asynchronous loop:

```csharp
await foreach (var item in client.Messages.Batches.ResultsStreaming(batch.ID))
{
    // inspect item.Result here
}
```

**"A status of `"ended"` means every request worked."** `ProcessingStatus` describes the batch. An ended batch may still hold requests that errored, were canceled or expired, which is why each `item.Result` gets its own check through the `TryPick...` methods.